`stop_reason` tells an app why a streamed Claude Messages API reply ended. In the Anthropic Python SDK it is read from `stream.get_final_message()` after the text loop. Four values matter most for streaming:

- `end_turn`: Claude finished the reply.
- `max_tokens`: the reply reached the request's length limit and is incomplete.
- `refusal`: Claude declined to respond, so the app should discard the text and clear it from the screen.
- `None`: the stream ended early, and the app should treat that as an interruption.